**Finding Claude Design projects that stayed behind in a multi-project move**

If you moved several standalone Claude Design projects to Claude and closed the results, a notice about the ones that didn't move appears on both the Artifacts page in Claude and the standalone version's home page, with a button like "Review 3 projects." Projects with blocking files remain standalone while the others go through. You can repair each one's files on the standalone site, or verify the selection and press "Move without those files." The results group these projects under "Can move without some files."